**Claude Haiku 4.5 and compaction**

*A teammate says compaction works with Claude Haiku 4.5, so I planned to add the `compact_20260112` edit to our Messages API calls. Are we good?*

Your teammate is probably thinking of Managed Agents. Claude Haiku 4.5 isn't listed for threshold compaction (automatic summarization at a token trigger) through the Messages API, where the listed Haiku model is Claude Haiku 5.5.

Managed Agents compaction, which is in beta and always on, does include Claude Haiku 4.5. On the Claude API, Claude Platform on AWS and Claude Models on Google Cloud (Anthropic managed), Managed Agents supports the same models as that platform's Messages API, plus Claude Haiku 4.5. Either use Claude Haiku 5.5 for your Messages API calls or run Claude Haiku 4.5 in Managed Agents on one of those platforms.